**I figured a Claude Managed Agents transcript disappears once the agent finishes its task. Is that how it works?**

That's a mistaken assumption. Sessions in Claude Managed Agents (beta) are stateful resources, and a session's transcript persists until you delete it. The agent finishing its work doesn't remove the transcript, so cleanup is a step you take yourself when you no longer want one kept.

A related condition concerns zero data retention (ZDR). Claude Managed Agents is not eligible for ZDR, with one exception: self-hosted Managed Agents under Legacy ZDR. Outside that case, treat the feature as ineligible and expect each session's transcript to remain until you delete it.